Indenting a list line in Claude Docs can be done two ways: with Tab, or with Cmd+] on Mac and Ctrl+] on Windows. Outdenting mirrors this, using Shift+Tab, or Cmd+[ on Mac and Ctrl+[ on Windows. Moving through a table relies on the same pair of Tab keys on both platforms, where the next cell is reached with Tab and the previous one with Shift+Tab.